Porting a sports recap generator to Claude Fable 5 looked like a one-line change, until the first test request failed with a 400 error. The old code caps reasoning at a fixed token budget for big matches, switches reasoning off for minor ones, and starts Claude's reply with "FINAL SCORE:" to force the format.

None of the three habits carries over. Claude Fable 5 and Claude Mythos 5 launched on June 9, 2026 with adaptive thinking as the only thinking mode. Manual extended thinking budgets, written as `thinking: {type: "enabled", budget_tokens: N}`, are not supported and return a 400 error. Assistant prefill, meaning text that the developer supplies as the start of the assistant's reply, also returns a 400 error. `thinking: {"type": "disabled"}` is not supported either.

The developer removes all three and describes the "FINAL SCORE:" format in the prompt instead.